# Jurisdiction and the element list: negligence claims in the claim-chart skill

The elements of a civil claim, and the pattern instructions that state them, vary by jurisdiction. The claim-chart skill in Anthropic's claude-for-legal GitHub repository (litigation-legal plugin) handles that variation in two ways, depending on the state. Negligence-based claims illustrate both.

For ordinary negligence the skill starts from Restatement (Second) of Torts § 281 and four elements: duty, breach, causation and damages. A California matter follows the CACI No. 400 formulation instead, adding negligence per se under CACI 418 when it applies. A New York matter follows PJI 2:10, which words proximate cause slightly differently.

Negligent misrepresentation begins from § 552 of the same Restatement, which the skill summarizes as justifiable reliance and pecuniary loss. New York imposes a further condition. Citing *Credit Alliance Corp. v. Arthur Andersen & Co.*, 65 N.Y.2d 536 (1985), the skill notes that the state requires contemporaneous privity or a relationship "so close as to approach that of privity".

In Delaware, New York and California matters, Claude raises such differences itself. When the state's formulation departs materially from the baseline, the civil chart opens with a single-line "Jurisdiction note". That note describes the divergence, says that the chart applies the state's formulation, and offers to reload if the user says that this is wrong.

Elsewhere the direction of inquiry is reversed. Claude asks the user whether the local pattern instruction adds, drops or rewords any of the elements, and it adopts the user's version when the answer is yes. In every jurisdiction the skill has Claude confirm the element list with the user before it maps any evidence.